Savri is a web analytics platform listed in the Claude marketplace on claude.com. Its listing carries the tagline "Privacy-friendly web analytics, ask in plain English." The platform describes itself as privacy-first, and it spells out that description in four points: it says it is GDPR-compliant by default, uses no cookies, does no IP storage, and involves no PII (personally identifiable information). These privacy statements are Savri's own claims about its product.